**From a user's question to the best-matching documents**

A text query becomes a set of matching documents through a short sequence. The question is first split into terms, and each term's frequency across the documents is then counted. Those counts determine how much importance each term receives, and the last stage picks the documents that best match the important terms. These four stages, tokenizing, counting, weighting and matching, make up BM25 (Best Match 25), the lexical search algorithm in Claude Academy's "Building with the Claude API" lesson on RAG (retrieval-augmented generation).